**What arguments does `$.ui.mount` need for a pane?**

*First time writing a UI test for a Claude Code mod. I know `$.ui.mount` draws my pane, but what goes inside the parentheses?*

Give it the same information Claude Code would pass to your `ui.render` hook for that render site, plus a `surface` naming the app. For a mod called `hello-tabs`, a pane mount in TypeScript looks like this:

```typescript
const ui = await $.ui.mount({
  plugin: 'hello-tabs',
  component: 'Pane',
  requestId: 'hello-tabs',
  viewport: { columns: 100, rows: 30 },
  surface: 'terminal',
  props: {
    title: 'Hello tabs',
    isFocused: true,
    bodyColumns: 60,
    placement: 'inline',
    scroll: { offset: 0, bodyRows: 10 },
    view: {},
  },
})
```

The `props` shown belong to a pane. For any render site, match `props` to what Claude Code would send there; the type declarations list the props of each site.